**Q: We only want our production deploy job to get Claude API tokens, meaning pushes to main in one repo and nothing from other branches. How would I lock a federation rule down like that?**

Use `match.claims` when you create the rule with `POST /v1/organizations/federation_rules`. It holds exact-match `{claim: value}` pairs that are compared with top-level claims of the verified JWT. Anthropic's example rule, named `prod-deploy-pipeline`, does what you describe with four pairs:

```json
"match": {
  "claims": {
    "event_name": "push",
    "ref": "refs/heads/main",
    "repository_id": "123456789",
    "repository_owner_id": "987654321"
  }
}
```

`event_name` restricts the rule to pushes and `ref` restricts it to the main branch. The `repository_id` and `repository_owner_id` pairs tie it to a single repository and its owner, so substitute your own values there. Rules on well-known shared issuers such as GitHub Actions and GitLab must constrain tenant identity.